# Spot the mistakes: a Ruby draft for the Claude tool runner

The tool runner in the Anthropic Ruby SDK is a beta helper that runs tools when Claude asks for them. This draft departs from its conventions in three places.

```ruby
class MultiplyInput < Anthropic::BaseModel
  required :a, Integer, doc: "First number"
  required :b, Integer, doc: "Second number"
end

class Multiply < Anthropic::BaseTool
  doc "Multiply two numbers"
  input_schema MultiplyInput

  def call(input)
    input.a * input.b
  end
end

runner = client.messages.tool_runner(
  model: Anthropic::Model::CLAUDE_OPUS_5_6,
  max_tokens: 1024,
  tools: [Multiply],
  messages: [{role: "user", content: "What's 12 times 9?"}]
)
```

**What is already right.** The two-class structure is correct. An `Anthropic::BaseModel` subclass declares the input fields, and an `Anthropic::BaseTool` subclass provides `doc`, `input_schema` and `call(input)`. A field that Claude may omit would be declared with `optional`, and a fixed set of choices is typed as `Anthropic::InputSchema::EnumOf["celsius", "fahrenheit"]`.

**Mistake one: the return value.** `call` hands back a bare integer. A number is encoded as a string before it is returned, so the body becomes `(input.a * input.b).to_s`. A hash would go through `JSON.generate({...})`.

**Mistake two: the namespace.** The method lives under beta messages, at `client.beta.messages.tool_runner(...)`.

**Mistake three: the tools list.** `tools` takes instances, so the class name needs `.new`.

With `call` fixed, the rest of the corrected script reads:

```ruby
client = Anthropic::Client.new

runner = client.beta.messages.tool_runner(
  model: Anthropic::Model::CLAUDE_OPUS_5_6,
  max_tokens: 1024,
  tools: [Multiply.new],
  messages: [{role: "user", content: "What's 12 times 9?"}]
)

runner.each_message do |message|
  message.content.each do |block|
    puts block.text if block.is_a?(Anthropic::Beta::BetaTextBlock)
  end
end
```

The `is_a?` test prints only the text blocks from Claude Opus 5.6 and skips the others.